`pincode_updated` is a customer SDK event in the Zoom Cobrowse SDK, and the zoom-cobrowse-sdk skill in the partner-built Zoom plugin says that customer/agent demos should treat its PIN as the only user-facing PIN. The skill marks this guidance as critical and gives three rules. Show one clearly labeled value in the UI, for example "Support PIN". Use that same PIN when the agent joins. Do not expose provisional or debug PINs from backend pre-start records to users.